US-only inference is enabled in Claude Enterprise by finding the setting of that name and turning on its toggle. The setting, available on usage-based Enterprise plans, keeps Claude's model processing on servers in the United States and applies to the entire organization. A change should take effect instantly, although there may be some delay depending on which of the Claude apps is in use.